Base44 is an app-building platform with a listing in the Claude Marketplace, where it is labeled "Powered by Claude." Its listing describes it as a way for teams in organizations to build, ship and run their own internal apps, with no developer required. The people who need an internal tool are the ones who create it and keep it running on Base44.